A Rivet-based Zoom integration that uses several modules has one port setting per module. The Zoom plugin for Claude lists seven in its Rivet SDK reference. The Meetings module's port goes in `RIVET_MEETINGS_PORT`, Phone's in `RIVET_PHONE_PORT`, Users' in `RIVET_USERS_PORT`, Accounts' in `RIVET_ACCOUNTS_PORT` and Video SDK's in `RIVET_VIDEOSDK_PORT`. Team Chat uses `RIVET_TEAMCHAT_PORT` and Chatbot uses `RIVET_CHATBOT_PORT`, which the sample `.env` file sets to 4002 and 4001 respectively:

```env
RIVET_CHATBOT_PORT=4001
RIVET_TEAMCHAT_PORT=4002
```